To have each session of one agent served from the same geography in Claude Managed Agents, record the choice once in that agent's model configuration. A particular session can still be given a different geography at session creation. Without any pin, each model request uses whatever the workspace's default inference geo is. The setting used for the pin and for the per-session override is `inference_geo`.